Service tokens at a logistics-chatbot company last eight hours by internal convention. A developer plans to reuse one to authenticate the back end to `auth.claude.com`.

Claude Platform OAuth (beta, subject to change) calls that JWT a client assertion and requires five claims:

- `iss`: the identity provider's issuer URL, exactly as registered through Workload Identity Federation.
- `sub`: the back end's subject, which must match the app's subject pattern if the settings have one.
- `aud`: exactly one audience, the value in the app's settings.
- `iat`: when the identity provider issued the JWT.
- `exp`: no more than the issuer's maximum lifetime after `iat`, 1 hour by default.

An eight-hour token exceeds that default, so she requests five-minute ones:

```json
{
  "iss": "https://idp.example.com",
  "sub": "workload:prod:claude-integration-backend",
  "aud": "https://auth.claude.com",
  "iat": 1791230000,
  "exp": 1791230300
}
```